tfcompat, the breaking-change check kept in `tools/tfcompat/` of the anthropics/terraform-provider-anthropic repository, runs offline and applies nothing. The Terraform steps it runs are validate and plan, each on the same configurations under two builds of the Anthropic Terraform provider: one from the base branch and one from the head of the change being tested.